BusyCal is a plugin listed in the Claude marketplace at claude.com/marketplace/plugins/busycal. Its listing sums up the plugin in one line: "Manage your calendars, events, tasks, and availability in BusyCal." With it, Claude works on those four things inside BusyCal on the user's Mac. The listing has an "Add to Claude" button and names 21 tools, among them `list_calendars`, `query_events`, `create_task` and `query_availability`.